The cache-read share, the portion of prompt tokens served from the prompt cache, varied with the timing of two cache-breaking edits (an effort switch and one added tool) in Anthropic's August 2026 triage-agent test on Claude Sonnet 5 with the 5-minute cache. It was 91% with no edits. It stayed at 91% when both edits came on the first request after compaction, the summarizing of earlier context. It dropped to 85% for mid-session edits and to 86% when the edits arrived on the request that triggered compaction.